**Q: With several clients set up in the privacy-legal plugin, can Claude look into one matter's files while working on another? And will it edit things without asking me?**

The matter-workspace skill in Anthropic's claude-for-legal repository addresses both points. On reading, it tells Claude never to read across matters unless the setting `Cross-matter context` is `on` in the practice-level CLAUDE.md, the file that holds the practice profile. Any reading from one matter into another depends on that setting. On writing, the last step of the skill's instructions is: "Show the user what changed and confirm before writing." That step comes after the dispatch to the five subcommands, which are `new`, `list`, `switch`, `close` and `none`.